An ordinary member of an end customer's Anthropic organization can open your platform's enrollment link but can't complete the linking of the Claude Platform user profile. If they're an admin or owner of another organization, they can switch to it. Otherwise the link has to be opened by an admin or owner of their organization. The Verification Portal signals this situation with the message **Admin access needed**.